Keiko runs a small bakery and just finished another round of Function tests. She keeps a spreadsheet for comparing old values with new ones, and she has fallen behind on it. She also wants to revisit her eating plan and check on her heart.

Claude can handle each of these through the Function Health connector, which links a Function member's lab results to Claude for Pro, Max, and Ultra users in the United States. To track progress over time, she asks:

```
How have my lab results changed since my last Function test?
```

To review her nutrition plan:

```
Show me my nutrition plan.
```

For an answer to a health question:

```
How's my heart health?
```

All three are ordinary chat messages sent once the connector is enabled. Keiko should still consult her physician for medical decisions.